**A customer set our app's cap to zero to pause us. Does that work, and will they get the usual cap alerts?**

It works, with no alerts. In Linked billing, in beta on Claude Platform, $0 USD is the lowest spend cap that a customer can set, and it refuses every request that your app bills to them. Anthropic normally emails the customer's Admin and Billing members when spend reaches 80 percent of the cap and again when it reaches the cap, but a $0 USD cap is the exception.

When they resume, they enter a new amount in whole dollars in the Console. Once your app is live there's no practical maximum. Different rules apply while it's still in testing.